Giving two groups of Claude Code users different plugin marketplaces means giving each group its own settings, since no key in the current schema targets a user or group. Three mechanisms can carry those settings. An administrator can deploy a separate managed settings file or MDM profile to each group's devices, verifying which source applies when an organization-wide one is also present. Defining one policy per group in the Claude apps gateway also works. Organizations on an Enterprise plan can use per-group server-managed settings.